**Decision guide: should Claude call `AskUserQuestion` in a QuickDesign pipeline?**

`AskUserQuestion` is a tool that gives the user a clickable picker in which each option names its tradeoff. The QuickDesign skill's confirmation rules (`confirmation-rules.md`, in the quickdesign plugin of anthropics/claude-plugins-community) direct Claude to use it when a gate is a choice between alternatives, and they name four cases in which it should stay unused. Each case can be put as a check on the message Claude is about to send.

1. **Is there anything to decide?** A mid-flight progress update such as "Seg 2 done, moving to Seg 3" reports status. The rules class such messages as status, not decisions, so they get no picker.
2. **Is it a yes/no question with no meaningful tradeoff?** Then the instruction is short: "just ask". Claude poses the question directly and makes no tool call.
3. **Is it open-ended approval that invites custom feedback?** When the user may want to describe a change in their own words, Claude uses a normal prose pause.
4. **Is it the Gate 1 plan summary?** This summary, emitted before any paid generation, stays as long structured prose.

A message that clears all four checks and offers real alternatives suits the tool. The skill's resolution question, asked when the brief gave no resolution and the cost multiplier is ≥2x, is one example: it offers "1080p (Recommended)", "720p" and "Auto", and each option carries its own description. A bare yes/no has no such tradeoffs to display, and a note that one segment has finished asks the user for no choice.